**Somebody told me that with Mailopoly an assistant can ping me with a question and then hold on until I reply. Is that actually a feature?**

Yes, according to Mailopoly's listing in the Claude marketplace on claude.com. The feature belongs to the Mailopoly Switchboard, which the listing presents as part of Mailopoly being "where your agents meet." Through the Switchboard, the listing says, an assistant can message you in two places, your inbox and your phone. It can also ask a question and wait for the answer, which is the behavior you were told about. The Switchboard is offered in addition to the plugin's other job, which is giving an AI assistant access to your email accounts through a single connection.